Before a parents' evening, a school principal needs a written summary of the new timetable and a short presentation on it. The hall's computer runs PowerPoint, and she wants a PDF to send to families afterward.

Claude Docs and Claude Slides, which Anthropic launched in beta on paid plans on September 16, 2026, cover both pieces. With Claude Docs she asks for a document, and she and Claude write it together. With Claude Slides she asks for a presentation, and Claude drafts the slides. If a sentence or a slide is off, she can edit it directly. For delivery, Anthropic lists these routes: present straight from Claude, or download as PowerPoint or PDF. She could take the PowerPoint file to the hall and email the PDF later.